**Q: I pulled our effective settings from the Claude Compliance API and a setting I expected just isn't there. Am I right that things our admins can't change get left out?**

You're right, with one exception. In the response from `GET /v1/compliance/organizations/{organization_id}/settings`, a setting that the organization's administrators cannot change is omitted from the list. Examples are a setting controlled by Anthropic policy and a setting that is not available to the organization.

The exception covers settings that report a compliance arrangement with Anthropic. The omission rule does not apply to them. The HIPAA compliance and Access Transparency settings, for instance, are always included, while some other arrangement settings are reported according to organization type (Claude Console or Claude Enterprise).